One service account key serves the whole organization at a bike-share company. An engineer writing station-status summaries wants her terminal commands to run in the operations workspace and wonders how the CLI would know which workspace she means.

With a personal or service account API key scoped to the organization, the `ant` CLI needs her to specify the workspace to run the command in. She can set `ANTHROPIC_WORKSPACE_ID`, which the CLI reads automatically:

```bash
export ANTHROPIC_WORKSPACE_ID=wrkspc_01...
```

She can also put the `--workspace-id` flag on the command:

```bash
ant messages create \
  --workspace-id wrkspc_01... \
  --model claude-opus-5-6 \
  --max-tokens 1024 \
  --message '{role: user, content: "Hello, Claude"}'
```

Either way, the value must be a `wrkspc_...` ID. Typing the workspace's display name, such as Operations, does not meet that requirement.